**I figured Claude has to rewrite a whole file to change one setting in its code execution sandbox. Is there really no in-place edit?**

There is one: the `str_replace` command of the `text_editor_code_execution` sub-tool. Claude supplies the `path`, the text to find in `old_str`, and its replacement in `new_str`:

```json
{
  "command": "str_replace",
  "path": "config.json",
  "old_str": "\"debug\": true",
  "new_str": "\"debug\": false"
}
```

The result content describes the change:

```json
{
  "type": "text_editor_code_execution_str_replace_result",
  "old_start": 3,
  "old_lines": 1,
  "new_start": 3,
  "new_lines": 1,
  "lines": ["-  \"debug\": true", "+  \"debug\": false"]
}
```

`old_start` and `old_lines` cover the text before the edit, while `new_start` and `new_lines` cover it afterward. `lines` is in diff format, with the removed line marked `-` and the added line marked `+`.